**Two commands share a name**

Beatriz's team uses a Claude Code plugin with its own release command called `ship`. One day she types it as usual and receives `Nothing started. /ship is a command built into Claude Code`.

The message appears because another command, such as one from a plugin, has the same name as Claude Code's built-in `/ship`, which opens a pull request or merge request. The built-in `/steward` prints an equivalent message when its name is shared.

To run the plugin's command, Beatriz types its full name, which she can read from the message or the `/` menu. It looks like this:

```text
/my-plugin:ship
```

If she wants the built-in command instead, she types `/ship` a second time, or `/steward` again when that was the command involved.